**Why spend limit calls return 429 Too Many Requests**

A 429 Too Many Requests response to a spend limit call means the organization has gone past 60 requests in a minute. The count is not kept per endpoint: reading effective limits, setting overrides and approving increase requests all add to the same total. This single per-organization cap covers all eight spend limit and spend limit increase request endpoints. It is the rate limit of the Claude Enterprise Admin API, which Enterprise-plan organizations with usage credits enabled can use in public beta.